A platform administrator at a fintech startup listed two approved hosts for Claude's shell commands. She later learns that one developer added more domains and another routes traffic through a proxy running on his own port.

One key in Claude Code's managed settings, the organization-wide policy, closes these gaps in Bash sandboxing:

```json
{
  "sandbox": {
    "network": {
      "allowManagedDomainsOnly": true,
      "allowedDomains": ["git.example.com", "packages.example.com"]
    }
  }
}
```

With `sandbox.network.allowManagedDomainsOnly` set to `true`, developers can no longer change `network.allowedDomains`, `WebFetch(domain:...)` allow rules, `network.httpProxyPort` or `network.socksProxyPort`. The two port settings matter as much as the domain list. Without the lock, traffic that a developer sends through their own proxy port skips the managed allowed and denied domains, so a managed host list alone does not cover that traffic.